# Design note: a plugin access report for Claude Enterprise

This report answers who can use each plugin, using the Plugins API and an Enterprise Admin API key whose `read:plugins` scope is accepted by `GET` endpoints. It branches on `owner.type`, because two mechanisms control access.

**Organization-owned plugins.** The report reads `GET /v1/organizations/plugins/{plugin_id}/installation_settings` and labels each `installation_preference` value:

| Value | Label |
| --- | --- |
| `required` | Installed; members cannot remove it |
| `auto_install` | Installed; members can remove it |
| `available` | Installable on request |
| `not_available` | Hidden |

The same values appear as `organization_installation_preference` on plugins and `default_installation_preference` on marketplaces, the containers that hold plugins.

A plugin can carry one setting per role-based access control group. For each member, the report collects the settings of that member's groups and picks the highest in the table's order, which runs from most to least permissive. If none of the member's groups holds a setting, the organization-wide value is used. Settings are reread on each run, since deleting a group erases its settings across all plugins.

An empty settings result is expected for plugins freshly created through the API. They begin without settings and inherit the marketplace default, which hides them (`not_available`) unless a default has been set.

**Member-owned plugins.** The report reads `GET /v1/organizations/plugins/{plugin_id}/shares`. An owner can share with all members, a group or named members, and does so in claude.ai. The report offers no edit action because the API cannot change shares. It labels these rows "shared" instead of "has access": when the organization turns off a kind of sharing, such shares stay listed but are inactive, and the list does not reveal that setting.